**When the report succeeds but the numbers look wrong**

Some mistakes with project and project tag reports in the Usage and Cost Analytics API (beta header `analytics-usage-cost-2026-08-24`) change what a report matches. Four symptoms and their likely causes follow.

**A tag filter finds nothing.** Compare the value's capitalization first. Tag values are case-sensitive, so `cc-4410` doesn't match `CC-4410`. If the value is right, check the key for a typo. A value on a key that your organization never created matches no usage at all. Capitalization of the key isn't the cause, because keys match in any case.

**A search for untagged usage returns everything.** An empty entry selects usage that has no value for a tag. On a key that doesn't exist in the organization, it matches all usage. Here `code` is misspelled:

```
tags[claude_project][cost_cdoe][]=
```

**Your code can't find the tag on a row.** Rows spell a key the way it's stored, whatever spelling the request used. If the stored key is `Cost_Code` and you grouped by `tags.claude_project[cost_code]`, read the row with `Cost_Code`. An Enterprise Admin API key that has the `read:project_tags` scope can list the keys in their stored form, which also shows whether a key exists.

**One project's total seems low.** Find out whether the project was upgraded. An upgraded project needs a separate `claude_project_ids[]` entry for each of its IDs. To collect IDs, send `group_by[]=claude_project_id` and read `claude_project_id` from the rows (`claudeProjectID` in PHP, `ClaudeProjectID` in C# and Go).